The `ncr-writeup` skill, part of Anthropic's Claude for Manufacturing plugin, writes nonconformance reports (NCRs), the formal records that something did not meet its requirement. Each report must cite the violated requirement to a document and a locator. When that requirement genuinely cannot be found, the skill's instructions tell Claude to flag the NCR as blocking and to list what was searched. The rule ends with a flat prohibition: "Do not invent it."